The MCP Inspector (https://modelcontextprotocol.io/docs/tools/inspector) is one of two places where a connector author should test an MCP connector before submitting it to the Claude directory. The second test adds the server to Claude as a custom connector. Anthropic asks authors to exercise every tool the server exposes in both ways, so a server with five tools should have all five called through the Inspector and all five called from Claude. This testing happens before the author opens the submission portal.